`session.thread_status_rescheduled` means that one thread in a Claude Managed Agents (beta) session hit a transient error and is retrying automatically. The session-level equivalent is `session.status_rescheduled`, which reports the same automatic retry for the session. Errors that occur during processing are described by `session.error`. That event includes a typed `error` object, and the object contains a `retry_status`.